Helm values and the Docker Compose `.env` are the configuration files that can be carried from a compromised MCP tunnel to its replacement in Claude Enterprise. The exception is a tunnel whose banner said "This is a beta tunnel," which needs new files. A file that you keep still describes the old tunnel, so put the new tunnel's ID and domain in it. Make that edit after the Owner creates the new tunnel and before you install.